**Two expiry rules seem to overlap on `review-summaries/` in our EFS bucket. Which one wins?**

The shorter limit does. In a customer-held S3 bucket for Enterprise Frontier Safeguards (EFS) on Claude Platform, a summary matches `anthropic-efs-review-expiry`, whose prefix is `review-` and which uses `review_expiry_days` for current and for noncurrent versions. It also matches `anthropic-efs-review-summaries-expiry`, which uses `transcripts_expiry_days` and 3 noncurrent days.

With the Terraform defaults (2555 and 28), a summary expires after 28 days. If you set `review_expiry_days` to 20 while `transcripts_expiry_days` stays at 28, it would expire after 20. Either way its noncurrent version lasts at most 3 days. Files under `transcripts/` have no such overlap: they expire after `transcripts_expiry_days`, and their noncurrent versions go 3 days later.